A beekeeping adviser written with the Anthropic Python SDK needs to summarize its chat without blocking the next question about hive inspections. Background compaction, a Claude API beta, fits: the compaction request runs while the conversation continues, and a one-worker thread pool can carry it.

```python
from concurrent.futures import ThreadPoolExecutor
import anthropic

client = anthropic.Anthropic()
executor = ThreadPoolExecutor(max_workers=1)
SYSTEM = "You advise hobby beekeepers."

# history is the conversation's message list
sent = len(history)
pending = executor.submit(
    client.beta.messages.create,
    model="claude-opus-5-6",
    max_tokens=16000,
    system=SYSTEM,
    betas=["compact-2026-09-04"],
    messages=history.copy(),
    compaction={"type": "summarize"},
)
```

`sent` records how many messages the request held, for the later swap. The request gets `history.copy()` while new turns keep being appended to the original list. `compaction={"type": "summarize"}` asks for the summary, and the program moves to the next turn without waiting. The ordinary conversation requests also pass `betas=["compact-2026-09-04"]`. Start this only when no other compaction request is pending.